**The one case where the Terraform provider block chooses the Claude workspace**

For most credentials, the Anthropic Terraform provider's `workspace_id` argument merely verifies the workspace. It actually picks the workspace for one kind of credential: a personal or service account key whose scope is the organization. Naming a workspace that the key can't use ends the run with an error. Acting in a workspace doesn't cost the key its organization access, because it can still manage those organization resources that accept it. Leave `workspace_id` out, and the same key counts as an organization-level credential.